**Q: Why do prototypes from AI coding tools so often get thrown away at larger companies?**

Anthropic's case study on Bolt, StackBlitz's natural-language app builder, blames fragmented design systems. By its account, most companies don't keep their design system in one place. Typography lives in a Google Doc, components are scattered across Figma files, Storybook instances and GitHub repositories, and spacing or layout guidelines sit in a wiki or only in an engineer's head.

The case study calls this gap a major barrier to enterprise adoption of AI development tools. A tool with no access to the company's actual design language produces generic-looking results that miss internal standards. A product manager builds something to communicate an idea, and an engineer then rewrites it entirely before it can ship.